**Q: I'm new to on-call. People say Claude Tag "watches monitors." What counts as a monitor here? Is it the screen on the wall showing our graphs?**

No, it isn't a physical screen. When Claude Tag watches monitors, a monitor means an automated check in a tool like Datadog or PagerDuty that fires an alert when a metric crosses a threshold. The monitor does the measuring and raises the alert. Claude's role comes alongside that: you ask `@Claude` in the Slack channel that receives the alerts to check the dashboards in those tools, or to investigate alerts as they arrive. For Claude to read dashboards and alert state, the channel needs a Monitoring connection.